**Consistent theme names across regions**

For product to hear identical theme names from each region, the people analyzing calls need a common taxonomy, common segment splits and a common brief format. In Claude Cowork all three travel inside a skill once it has been tailored. CS and sales teammates who receive it can apply it to their own transcripts. The thing to share is the customized `/call-summary` skill.